Benjy Kest, Chief of Staff at Impel, explained in Anthropic's customer story what the company required when it extended Claude beyond engineering. Impel builds vertical AI solutions for automotive dealers and OEMs. Kest said: "As a company trusted by thousands of automotive dealers, we needed powerful models without compromising company or customer data." He went on to say that Impel's InfoSec and Legal teams "were particularly impressed with Anthropic."